To keep SDK field names from being guessed, the TypeScript MCP server quickstart for Claude Managed Agents (in anthropics/claude-quickstarts) has Claude check every SDK call against the full Managed Agents API reference for agents, sessions, events and environments. Its CLAUDE.md makes loading that reference the first step of any setup, extension or debugging request, and the way to load it is to invoke the `/claude-api` skill.